**Q: User Profiles aren't generally available in the Anthropic Ruby SDK yet, are they? I've been waiting for that, and for some way to follow enforcement.**

User Profiles became generally available in version 1.81.0 of the Anthropic Ruby SDK, released on 2026-10-20, so the wait is over. Enforcement and status features followed quickly. Version 1.82.0, also dated 2026-10-20, added user profile enforcement events and organization webhook endpoints. Version 2.1.0 (2026-10-21) added enforcement status, enforcement actions and a filter to user profiles.

Version 2.7.0 (2026-11-09) then added the `user_profile.program_status_updated` webhook event and accepted it on organization webhook endpoints. Use 2.7.0 or later if you want everything listed here.